# Worked Example: From an Idea to a Backtest with the Keel Plugin

Suppose a trader has an idea for a rule-based strategy on Hyperliquid crypto perpetual futures (perps) and has connected the Keel plugin to Claude. Following Keel's Claude marketplace listing, the work proceeds in four stages.

**Describing and building.** The trader describes the strategy to Claude, which constructs it from Keel's strategy components. The plugin lists three component tools, `keel_components_search`, `keel_components_detail_batch` and `keel_components_compose_help`, and four strategy tools, `keel_strategy_compose`, `keel_strategy_diff`, `keel_strategy_fork` and `keel_strategy_get`.

**Backtesting.** A backtest replays a strategy against past data. Claude runs this one on real Hyperliquid history, with fees and slippage counted. Slippage is the difference between the expected price of a trade and the price actually obtained. Five tools in the plugin carry the backtest name:

```
keel_backtest_run
keel_backtest_compare
keel_backtest_positions
keel_backtest_summarize
keel_backtest_watch
```

**Explaining.** Once the backtest has results, Claude explains them to the trader. Keel cautions that backtest results do not predict future returns.

**Running it for real.** If the trader decides to put capital behind the strategy, that step happens outside the conversation. According to Keel, Claude cannot move money, cannot place orders, and cannot run a strategy with real capital through the plugin. The trader starts the strategy in the Keel web app and stops it there as well.